`initial_events`, the list of events passed when creating a Claude Managed Agents session, rejects four event types for two reasons. The three tool-result kinds, `user.tool_confirmation`, `user.tool_result` and `user.custom_tool_result`, are refused because no agent turn exists yet for them to answer. The fourth, `user.interrupt`, is refused because a session being created has no turn to stop.